A museum audio-guide chatbot saves each Claude reply in a database. One column, sized from a few early samples, holds the scrambled-looking value attached to Claude's reasoning. Longer values get clipped, and a teammate proposes decoding them to find a shorter ID.

That value is the thinking block's `signature`, and it contains the full thinking in encrypted form. The Claude API relies on it for two jobs: verifying that Claude wrote the block, and restoring the reasoning on later requests. It's opaque, so code shouldn't parse it or depend on its length.

The column should accept text of any size and keep the string exactly as received. Turning off visible reasoning won't shrink it either, because the signature is the same for every `display` value, whether `"summarized"`, `"omitted"`, `"updates"` or `"titles"`.